**Checking a machine before running the Java MCP chatbot**

A machine with a Java release older than 17, or a Maven release older than 3.6, does not meet the requirements of the Java chatbot example for the Model Context Protocol (MCP). Although the project is written in Java, npm is needed as well, and it brings `npx` with it. Two credentials complete the list: one API key from Anthropic for Claude and one from Brave Search. These conditions apply to the Spring AI example called brave-chatbot.